CodeRabbit drew a finding about AI-generated code from millions of code reviews, according to the page for the webinar "Plan First, Ship Faster: How CodeRabbit Built Agent Orchestration on Claude." The company saw that code generated by AI produced 1.7x more issues than code written by humans. It also saw that most of those issues traced back to misalignment, meaning a gap between what the developer meant and what the coding agent built.